**Block types in `content.body` (Zoom Chatbot API)**

`content.body` is the array of blocks inside a Zoom Chatbot API message card, the JSON structure for Team Chat chatbot messages. The team-chat skill in the partner-built Zoom plugin for Claude lists four kinds of block that the array can hold:

```text
message       text
fields        key/value rows
actions       buttons
attachments   images/links
```

A `message` block carries text, a `fields` block lays out key/value rows, an `actions` block holds buttons, and an `attachments` block holds images or links.